A platform lead at an insurance firm has a spreadsheet of Model Context Protocol (MCP) clients and servers that teams will upgrade on different schedules. He has been testing pairs by hand to find which ones break.

The compatibility matrix in MCP revision `2026-07-28` answers this by era. Modern implementations (`2026-07-28` and later) send version, identity and capabilities as per-request metadata. Legacy ones (`2025-11-25` and earlier) open a session with `initialize`. Dual-era ones support both. Of the nine client and server combinations, only two fail: a modern client with a legacy server, and a legacy client with a modern server. Modern with modern works, legacy with legacy works according to the legacy revision, and every combination in which either side is dual-era works. He can label each row by era and look for those two pairings.